**Do I still have to write the tool's JSON schema by hand?**

*I've always written tool schemas myself. Is that needed for `@beta_tool` in the Anthropic Python SDK too?*

No. The `@beta_tool` decorator inspects the function's arguments and docstring and extracts a JSON schema representation from them. Take this function:

```python
from anthropic import beta_tool

@beta_tool
def sum(left: int, right: int) -> str:
    """Adds two integers together.
    Args:
        left (int): The first integer to add.
        right (int): The second integer to add.
    Returns:
        int: The sum of left and right integers.
    """

    return str(left + right)
```

It becomes the definition below. The docstring's opening sentence is the `description`, each property is described from `Args:`, both integer arguments are `required`, and `additionalProperties` is `false`.

```json
{
  "name": "sum",
  "description": "Adds two integers together.",
  "input_schema": {
    "additionalProperties": false,
    "properties": {
      "left": {
        "description": "The first integer to add.",
        "title": "Left",
        "type": "integer"
      },
      "right": {
        "description": "The second integer to add.",
        "title": "Right",
        "type": "integer"
      }
    },
    "required": ["left", "right"],
    "type": "object"
  }
}
```